**Troubleshooting: no skills or Add option when uploading `clinical-trial-protocol-skill` in Claude.ai**

*Symptom.* You have the ZIP file for `clinical-trial-protocol-skill`, the package for Claude's Clinical Trial Protocol Draft Generation demo skill, which drafts initial phase 2 or 3 trial protocols. When you go to upload it in Claude.ai, you can't find skills, or you can't find Add.

*What should happen.* An individual Claude user downloads the ZIP file, reviews the sample skill thoroughly, and adjusts it to fit their workflow. They then open skills in Claude, select Add, choose the upload option, and pick the skill zip file.

*Fix for an individual user.* Search Settings for "Code execution" and make sure it is on. After that, return to skills in Claude and look for Add again.

*Fix for a member of a Team or Enterprise plan.* Contact your team admin.

*If you are the organization owner on a Team or Enterprise plan.* Your check is in Organization settings. Search there for "Skills" and click the first result, then verify that two switches are turned on: the one for skills and the one for code execution. An owner does this before uploading the zip file for the organization.

The search terms differ by role. An individual searches Settings for "Code execution", and an owner searches Organization settings for "Skills". Both roles work from the same `clinical-trial-protocol-skill` download and both review and edit it before the upload.